A freelance developer named Tomasz maintains a booking app for a yoga studio. He works from a laptop that sleeps at night and travels with him, and he wonders whether a daily error review would force him to rent a server just to keep a script alive.

The Sentry triage quickstart for Claude Managed Agents (agents that Anthropic runs on its own platform) needs no such machine. No host process stays running, because both the cron schedule and the refreshable Sentry OAuth credential live on Anthropic's platform. The schedule is this cron expression:

```
0 9 * * 1-5
```

It means weekday mornings at 9 AM Eastern. At that time it fires a deployment, and the deployment starts a Managed Agents session that does the triage. Tomasz creates the schedule once with `uv run python deploy.py`, after setup.